**How to Install Anthropic's Sales Plugin**

The sales plugin is one of Anthropic's plugins in the GitHub repository anthropics/knowledge-work-plugins. It researches prospects, preps for calls, reviews pipeline, drafts outreach and builds competitive battlecards. Its connectors, the links between Claude and outside tools, cover Slack, HubSpot, Close, Clay, ZoomInfo, Notion, Jira, Fireflies and Microsoft 365.

**In Claude Cowork.** Install plugins from claude.com/plugins.

**In Claude Code.** Installation takes two commands, in order. Add the marketplace first, then install the specific plugin:

```bash
# Add the marketplace first
claude plugin marketplace add anthropics/knowledge-work-plugins

# Then install a specific plugin
claude plugin install sales@knowledge-work-plugins
```

**After installing.** Plugins activate automatically. Skills, the domain knowledge a plugin carries, fire when they are relevant. Slash commands become available in your session; the sales plugin offers `/sales:call-prep`, and the data plugin, once installed, offers `/data:write-query`.

**If you want a plugin this repository lacks.** Only Anthropic's own plugins are hosted in anthropics/knowledge-work-plugins, so its `.claude-plugin/marketplace.json` file should not be read as the list of all Claude plugins. Look for plugins at claude.ai/plugins. To offer a plugin you have written, submit it at claude.ai/directory/manage, since pull requests to the repository are not actively maintained.